Before leaving for another job, an engineer at a veterinary-supplies wholesaler connected an Amazon S3 bucket to the Claude workspace behind its order assistant. His replacement now sees a twelve-digit AWS account assuming IAM roles in the company's account and can't tell whose it is. The bucket is customer-owned storage for Enterprise Frontier Safeguards (EFS), which is in beta on Claude Platform, and the setup created those roles. The Claude Console's setup files name the Anthropic AWS account `804820989669`, so that is the account expected to assume them. To confirm, she opens **Event history** in AWS CloudTrail in `us-east-2`, even if the bucket is in a different region, and compares each `AssumeRole` call into those roles with the account that her own setup file named. Should another caller appear, she contacts her Anthropic account team.